An email sent through Zoom Mail from code must first be written as an RFC 2822 message and then base64 encoded. In the example from the partner-built Zoom plugin for Claude, the From, To and Subject lines, a blank line and the body form one string, which `btoa()` encodes into `encodedMessage`. That value goes into the `raw` field of a JSON body, with a bearer token, in a request to the Zoom Mail REST API's send endpoint:

```javascript
const response = await fetch(
  `https://api.zoom.us/v2/emails/mailboxes/${mailbox}/messages/send`,
  {
    method: 'POST',
    headers: {
      'Authorization': `Bearer ${accessToken}`,
      'Content-Type': 'application/json'
    },
    body: JSON.stringify({
      raw: encodedMessage
    })
  }
);
```